**Q: I'd like Claude to turn plain-English questions into database queries. Has Anthropic published a tutorial on that, and what does it cover?**

Yes. The guide is called Text-to-SQL with Claude, and it sits in the `capabilities/text_to_sql` folder of Anthropic's claude-cookbooks repository on GitHub. Text-to-SQL means taking a request written in natural language and producing an SQL query from it. The guide teaches how to generate complex SQL queries this way, and it names three approaches for doing so: prompting techniques, self-improvement, and retrieval-augmented generation (RAG), a method that supplies Claude with domain-specific knowledge. It is one of the guides in the Capabilities part of the Claude Cookbooks, which also has guides on classification and on RAG.